If you don't want to be charged for another billing period of Claude, leave a margin of 24 hours or more between cancelling and your next billing date. Waiting until the final hours before that date misses the window for avoiding the next charge. This 24-hour notice applies when cancelling either of these paid plans, Claude Pro or Claude Max.